A restaurant group received a single shipment of commercial ovens that did not match the order, and its general counsel wonders which legal test governs the dispute with the seller. The claim-chart skill, part of the litigation-legal plugin in Anthropic's claude-for-legal repository on GitHub, addresses this in civil mode, where it maps a claim's elements against the evidence.

When a breach of contract claim involves goods and the jurisdiction follows Article 2 of the Uniform Commercial Code (U.C.C.), the skill tells Claude to load the U.C.C. breach elements. The skill describes those jurisdictions as all 50 states except Louisiana. The elements it lists are conforming tender, acceptance / rejection / revocation, cure, cover and seller's remedies. Claude is instructed to present these next to the common-law breach elements and let the user pick, so the general counsel chooses which set the chart uses.